Final decision authority and participation in governance of the Model Context Protocol (MCP) project go to the people who provide technical leadership and steward the protocol. Entry comes through an invitation, and the invitation follows sustained contribution in the Maintainer role. SEP-2148, the "MCP Contributor Ladder" created on 2026-01-15, gives this role the name Core Maintainer.